**Which runs receive `workflow_run.status_running` after a budget update**

`workflow_run.status_running` goes to each workflow run that the budget paused, once a Claude Managed Agents (beta) session's cap is changed or removed. A run paused by an interrupt is excluded, even if the interrupt was sent while the session was at its budget. That run stays paused and the update produces no such event for it. Continuing it takes two actions in order: change or remove the budget, then send a `user.message` asking the agent to continue its runs.